Up to 24 hours can pass before a mistake in allowed addresses shows up on a running Claude Enterprise MCP tunnel. Say the egress address of a host is deleted while its tunnel client is connected. Nothing changes for that client right away, and the `HTTP 403 Forbidden` log line appears only when it next connects, an event that occurs within 24 hours. This timing is how the Claude IP allowlist applies changes to connected tunnel clients.